**What install behavior did this plugin collection start with?**

A help-desk lead named Tomás is documenting his company's plugin setup and wants to know whether the collection an admin created was meant to install plugins automatically, require them, or just offer them.

The starting value is recorded in Anthropic's Compliance API activity feed (`GET /v1/compliance/activities`). On the `marketplace_created` activity, which logs an admin creating an organization marketplace, the optional `default_installation_preference` field shows the default the marketplace was created with. It can be `required`, `auto_install`, `available` or `not_available`.

Two limits matter for his write-up. The default only governs plugins in that marketplace that lack a preference of their own. And if the admin chose no default at creation, the field is simply absent, so Tomás should not treat a missing value as any of the four options.

```
GET /v1/compliance/activities?activity_types[]=marketplace_created
```